An IT administrator has been asked to prepare workstations for a team that will write a custom video application. Before ordering machines and software, she needs the minimum versions.

The `video-sdk/windows` skill in the Zoom plugin for Claude gives these system requirements for developing with the Zoom Video SDK for Windows:

- Operating system: Windows 10 (1903 or later) or Windows 11.
- Architecture: x64 is recommended, and x86 or ARM64 are also listed.
- Visual Studio: 2019 or 2022, in the Community, Professional or Enterprise edition.
- Windows SDK: 10.0.19041.0 or later.
- .NET Framework: 4.8 or later, needed for C# applications.

A machine on a Windows 10 release older than 1903 falls outside these requirements. Developers who write only in C++ are not covered by the .NET Framework line, which the skill ties to C# applications.